`POST /v1/user_profiles` has no required fields, so its smallest valid Claude API request sends this body:

```json
{}
```

The response is a user profile, the record that lets Anthropic tell one end customer's requests apart from others, with an ID that starts with `uprof_`. Since the body omits `access_type`, the new profile has the `application` type, which is for end customers who use your product.